The Apache License, Version 2.0 covers contributions to anthropics/anthropic-sdk-typescript, the GitHub repository of the Anthropic SDK for TypeScript (`@anthropic-ai/sdk` on npm). CONTRIBUTING.md states that by contributing to the repository, a person agrees that their contributions are licensed under it. The guide refers readers to the repository's `LICENSE` file.